Someone checking today's authoritative requirements for the Model Context Protocol (MCP) should consult the current specification and its changelog, because an SEP that has reached Final status preserves a design as it was accepted and omits later changes. The contributor ladder document is in that state. David Soria Parra and Sarah Novotny wrote it, Soria Parra also sponsored it, and it went in as PR #2148 with the type Process and a creation date of 2026-01-15. Its number and title are SEP-2148, "MCP Contributor Ladder".